Yuki, a platform engineer at a bicycle maker, sends several changes to a stored Claude Tag service login in one request, and one change is refused. She needs to know whether the others took effect and whether her scripts must track a new identifier.

The request was Update Bundle Credential in Anthropic's beta organization API, which changes a credential held by a Bundle, a Claude Tag configuration:

```
POST /v1/organizations/claude_tag/bundles/{bundle_id}/credentials/{credential_id}
```

If any field is refused, no field is stored, so nothing changed and she can correct the request and send it whole. The credential keeps its identifier through an update, and a field left out is unchanged. She also checks `read_only`: a credential whose `read_only` is true is changed in claude.ai.